**Q: My iOS app already uses Apple's on-device model through `LanguageModelSession`. If I want Claude instead, do I have to throw that code out and write an HTTP client?**

No. Claude for Foundation Models, the Swift package `ClaudeForFoundationModels`, plugs Claude into Apple's Foundation Models framework as a server-side language model. It conforms Claude to the framework's `LanguageModel` protocol, so you drive Claude with the same `LanguageModelSession` API you use for Apple's on-device model. Calls to `respond(to:)`, streaming, guided generation and tool calling all work the same way.

The package is in beta. It targets the server-side language model API that Foundation Models introduced in the OS 27 betas, and its APIs may change before general availability.